`<sub>` and `<super>` are the ReportLab XML markup tags that Anthropic's `pdf` skill (anthropics/skills repository) uses inside `Paragraph` objects: `<sub>` for subscripts and `<super>` for superscripts. For canvas-drawn text that is not in a `Paragraph`, the skill says to adjust font size and position manually instead of using Unicode subscript or superscript characters.

```python
from reportlab.platypus import Paragraph
from reportlab.lib.styles import getSampleStyleSheet

styles = getSampleStyleSheet()

# Subscripts: use <sub> tag
chemical = Paragraph("H<sub>2</sub>O", styles['Normal'])

# Superscripts: use <super> tag
squared = Paragraph("x<super>2</super> + y<super>2</super>", styles['Normal'])
```